**Walk me through the AWS side of linking an account to Anthropic. What do I type, and what does my AWS admin end up creating?**

In Anthropic's Verification Portal, select AWS, enter the 12-digit account ID, and answer the question **Which kind of AWS account is this?** The portal then shows a setup for that account, which an AWS account admin runs.

That setup gives Anthropic a role named `AnthropicVerification`. Its only permission is to read its own definition. To hand the work to your admin, click **Or use the AWS CLI**, which reveals the commands to send. These steps aren't the route to Enterprise Frontier Safeguards or zero data retention on Amazon Bedrock, where the link starts from AWS.